### Paused versus finished

A Claude Managed Agents session that goes idle may be done with its turn, or it may be holding for something that only the client can provide. Both situations produce the same event type, `session.status_idle`, so a custom tool streaming loop cannot break on the type alone. It inspects the stop reason and stays in the stream while that reason is `"requires_action"`. A guarded `case` expresses this in Python:

```python
match event.type:
    case "session.status_idle" if event.stop_reason.type != "requires_action":
        break
```